# Questions and answers: GitHub setup for a second project or a new repository

These answers cover Projects in Claude Code, in public beta on Pro, Max, Ultra, Team, and Enterprise plans. A project is a conversation where Claude coordinates related tasks as threads.

**Do I have to set up GitHub again for every project I create?**
Mostly no. Your GitHub account is connected to Claude one time. The Claude GitHub App, which you grant the repositories a project uses, is installed once for each repository.

**Can one install cover many repositories?**
Yes. A single install serves a whole GitHub organization if you give the app all of its repositories.

**When does setup come back?**
It returns when you add a repository that the Claude GitHub App doesn't cover yet, or one that sits in a GitHub organization enforcing SSO (single sign-on).

**How do I tell which step I skipped?**
The **New project** dialog and the project page both name the unfinished step and link to where it can be completed. After you finish it there, click **Check again** if the dialog offers that option.

**I finished the step and the repository still isn't listed. What now?**
Open the Claude GitHub App's installation on GitHub and look under **Repository access** to confirm the repository is there. For a personal account, the installation is at github.com/settings/installations.

**Can I finish an install on my organization's repository myself?**
Only if you are an organization owner. Otherwise GitHub sends the owner an install request, and the project waits for approval before it can use the repository.